`ant apply`, the `ant` CLI command for Claude API resources, depends on the previous CI run's `claude-lock.json` reaching the default branch. Without it, the next run creates the new resources a second time, scheduled deployments included, or refuses to apply if the earlier run also updated a resource. On GitHub the cause is rules that block direct pushes to that branch. To let the workflow push, add a GitHub App to the ruleset's bypass list and set `token` in the `actions/checkout` step to the app's installation token.